**E2B deployment of a Claude Agent SDK agent**

E2B can run the Python Claude Agent SDK research agent from the Claude Cookbook notebook "Hosting your agent". Build a template named `research-agent` from the notebook's `hosting/Dockerfile`, create a sandbox from it, start the server in the background, and ask for the host on port 8000:

```python
from e2b import Sandbox
sbx = Sandbox(template="research-agent") # template built from hosting/Dockerfile
sbx.commands.run("./hosting/entrypoint.sh serve", background=True)
url = sbx.get_host(8000)
```

Mount something at `/data` so that sessions persist.